**Q: Why does Claude Code seem less focused late in a long session? I've had one going all afternoon and it feels like it's drifting.**

Anthropic's guide to CLAUDE.md files, published November 25, 2025, attributes this to irrelevant context building up over time. It lists three kinds of material that fill Claude's context window: file contents from earlier tasks, command outputs that no longer matter, and tangential conversations. As the signal-to-noise ratio drops, the guide says, Claude struggles to maintain focus on the current task.

The remedy it recommends is the `/clear` command, used between distinct tasks. That command resets the context window and removes the accumulated history while keeping the project's CLAUDE.md configuration in place.